Legacy ZDR is the one exception to the rule that Claude Managed Agents (beta) is not currently eligible for Zero Data Retention (ZDR), and it applies to self-hosted Managed Agents only. HIPAA Business Associate Agreement (BAA) coverage is not currently available for Managed Agents. Sessions are stateful resources, with transcripts that persist until you delete them. If you use a self-hosted sandbox, you decide whether to retain or delete the copies of tool inputs and outputs on your infrastructure.